An operator of electric-vehicle chargers runs 600 sites, each with its own daily agent job that reviews fault logs. A product manager now asks for a second job per site, a weekly revenue recap, and the developer wants to know whether there is room before writing the provisioning script.

Those jobs are scheduled deployments in Claude Managed Agents (beta header `managed-agents-2026-04-01`): each one runs an agent on a recurring cron schedule and creates a session at every firing. The maximum is 1000 scheduled deployments per organization. Two per site comes to 1,200, which is 200 over, and any other scheduled deployments in the same organization count toward the same 1000.

More are requested by contacting Anthropic support, so that request belongs ahead of the rollout. Within the standard limit, the existing 600 leave space for 400 additional deployments.